A general counsel has ten minutes before a morning meeting and needs to see which policy fixes are late, which are close, and who holds them.

Mode 2 of the gap-surfacer skill, part of the regulatory-legal plugin in Anthropic's claude-for-legal repository, is a status report template laid out for this. Under the title "Open Gaps", it opens with a bottom line: how many gaps need action by what date, and the top 3. The items then fall into six groups:

- 🔴 Overdue
- 🟠 Due in <30 days
- 🟡 Open
- 👀 Watch items
- In progress
- Recently closed (the last 5, each with its resolution)

The Overdue table lists ID, requirement, policy, owner, due date and days over. Three summary lines follow the groups: the oldest open gap with its age in days, a breakdown of gaps by owner, and the number of owner notifications sent out of total gaps.